**Q: How long is the study population part supposed to be when Claude drafts a protocol with the clinical-trial-protocol skill?**

About 200 lines. The clinical-trial-protocol skill in Anthropic's GitHub repository anthropics/healthcare includes a Step 2 subskill, Clinical Protocol Foundation (`references/02-protocol-foundation.md`), which tells Claude to generate Section 5, Study Population, and calls it "a critical section requiring detailed criteria." The heading sets a 200-line target, and each of the five subsections has its own:

- 5.1 Inclusion Criteria: 100 lines
- 5.2 Exclusion Criteria: 60 lines
- 5.3 Lifestyle Considerations: 20 lines
- 5.4 Screen Failures: 20 lines
- 5.5 Strategies for Recruitment and Retention: 30 lines

Inclusion criteria get the most space. The five subsection targets add up to 230 lines, slightly more than the 200 in the heading.